**My parser pairs every code execution call with a result from the same response, and it crashes whenever one of my own tools is called too. Is the API dropping results?**

Nothing is dropped; the result is deferred. When Claude calls a client tool (one your application runs) alongside the code execution tool, the Claude API returns the code execution call without its result. Run your client tools and send back their `tool_result` blocks. The code execution result then arrives in a later response.

Change the parser so that it tolerates an unmatched call and keeps it pending across responses. A result block such as `bash_code_execution_tool_result` carries a `tool_use_id` that matches the ID of the earlier call, which lets you pair them once it shows up.